Completion summaries, executive summaries, quick reference guides, next steps documents and task completion reports may look helpful, but one equity research skill holds that they waste context and fall outside the professional workflow. For that reason Claude is instructed to hand over each task's specified outputs and nothing more. The rule is the deliverables policy of initiating-coverage, the initiation report skill in the anthropics/financial-services GitHub repository.